**Greptile as a Claude Code plugin**

Greptile is an AI-powered code review agent. It integrates with two code hosting platforms, GitHub and GitLab, and produces automated review comments on pull requests (PRs), which are proposed code changes submitted for review. The claude.com plugin marketplace lists a Greptile plugin that makes this agent usable from Claude Code.

The plugin changes where a developer handles review feedback. With it, Greptile's automated PR review comments can be viewed directly from Claude Code, and they can be resolved there as well. According to the marketplace listing, this eliminates context-switching between the terminal and the browser. Context-switching here means moving back and forth between two tools to finish one job: reading a comment in one window and acting on it in another.

It helps to keep two things distinct. Greptile is the agent that reviews code on GitHub and GitLab and generates the comments. The plugin is the integration that brings those comments into a Claude Code session, where they can be read and marked as resolved.

The marketplace page describes the plugin in short as an "AI code review agent for GitHub and GitLab." The page showed 56,611 installs.